**Most of what I've heard about the Print.com connector for Claude is about pricing new products. What about orders I've already placed? I'd love to check on those too.**

Existing orders are covered. The Print.com connector for Claude has a feature that Print.com calls "Manage orders," which lets you ask about order details or request information about your order history at Print.com. You ask in ordinary conversation, as with the connector's catalogue, pricing and shipping features, and you stay inside Claude while doing it. The connector's list of eight tools includes `get_orders`.